Yuki writes Claude Code prompts that mix Japanese sentences with file paths. She wants to change only the folder name in `src/utils/foo.ts` and wonders where a jump by word will land.

Claude Code's word shortcuts are `Alt+B`, `Alt+F`, `Alt+D`, `Option+Delete`, and `Ctrl+Backspace`. They define a word as a run of letters and digits, so punctuation such as `_`, `.`, and `/` acts as a separator. From the end of her path, repeated `Alt+B` presses stop at the start of `ts`, `foo`, `utils`, and `src`. Three presses put her at `utils`.

Her Japanese text is covered too: in writing without spaces, such as Chinese or Japanese, these shortcuts still move or delete one word at a time. The conventions apply in Claude Code v2.1.261 and later, and on macOS `Alt+B`, `Alt+F`, and `Alt+D` require Option configured as Meta.